**Applying one setting to all Claude Code groups from a script**

On an Enterprise plan, Claude Code group configurations don't merge with each other, so a restriction meant for every member has to appear in each group's configuration and in the catch-all for members who match none. A script can do that copying. Before it can run, the Primary Owner must create an Admin API key, since no other role is able to create one for this purpose. The interface that the script calls with this key is the Claude Code Managed Settings API, currently in beta.